So that a lawyer decides whether lower-confidence material is acceptable, thin research results must be reported rather than quietly patched. When the configured legal research tool yields little or nothing on a needed rule, such as the scope of an implied license, Claude is instructed to stop and ask before using the web or model knowledge. The choices offered are a broader query, another research tool, a web search tagged `[web search — verify]`, or flagging the point as unverified and stopping. Anthropic's claude-for-legal `/ip-clause-review` skill calls this rule "No silent supplement."